Legacy models do not require a separate lookup when a developer checks lifecycle information on Claude Platform. An engineer weighing a move from Claude Sonnet 5 (legacy, model ID `claude-sonnet-5`) to Claude Sonnet 5.6 can read the lifecycle status and retirement commitment of the older model next to those of the newer one. This works because a single page, titled "Model deprecations", includes every Claude model.